The evals README of anthropics/k12-teacher-skills offers two suggestions for refining LLM-as-judge scoring, where a language model grades lesson materials against rubric criteria. One is optional: create individual LLM judges whose prompts give more detailed instructions for each criterion. The other is to calibrate the judging over time, by modifying the rubric's `What pass requires` field or tuning the judge prompts. For this the README suggests a simple loop of partnering with education practitioners or researchers.